Requests to a Claude model that requires data retention will fail when they come from a Legacy ZDR (Zero Data Retention) workspace whose organization lacks Anthropic's authorization for that model under Legacy ZDR. One fix is to move the traffic to a workspace on Anthropic-managed storage, accepting that Anthropic then keeps encrypted copies of the prompts and responses. To stay on ZDR, send the requests from a workspace configured for the beta offering Enterprise Frontier Safeguards (EFS).